An engineering manager at an insurance software firm knows that a step people must remember gets skipped. She wants automated review and fixes on all her team's changes, with nobody needing to type a command.

Turning Anthropic's Claude Ship on for an entire repository does this. It then works across the team's pull requests automatically, and developers do not need to invoke the `/ship` command in Claude Code.

The parts start in different ways. An admin turns on Code Review, which posts findings, and PR Steward, which works on fixes, for each repository. Claude Approvals, which applies the team's approval policy, starts when a connected repository has a policy file on its default branch. Adding that file to the default branch is therefore what starts it, and an admin can turn Claude Approvals off.